The `_embed_and_store` method of `ContextualVectorDB`, a Python class from the Claude Cookbook contextual retrieval guide (September 13, 2024), converts context-prefixed text chunks into embedding vectors. It calls Voyage AI's `voyage-2` model on slices of 128 texts, flattens the per-batch results into a single list, and keeps the matching metadata beside it.

```python
def _embed_and_store(self, texts: list[str], data: list[dict[str, Any]]):
    batch_size = 128
    result = [
        self.voyage_client.embed(texts[i : i + batch_size], model="voyage-2").embeddings
        for i in range(0, len(texts), batch_size)
    ]
    self.embeddings = [embedding for batch in result for embedding in batch]
    self.metadata = data
```